**Q: I'm new to protocol writing. When Anthropic's clinical-trial-protocol skill drafts the short-term risks, what is it supposed to put there?**

The skill, in the anthropics/healthcare repository, tells Claude to list 5-10 specific risks that occur during or shortly after the intervention. These go under Immediate Risks in the Known Potential Risks subsection.

For a drug, the list covers common adverse events by frequency and severity with citations, serious adverse events, and organ toxicities with grades. The skill's sample wording is "Nausea 60-70%, mostly Grade 1-2 (Smith et al., NCT01234567)". For a device, it covers procedural risks such as infection rates and bleeding, device malfunction rates, and immediate complications. Risks from the study procedures themselves, such as blood draws, imaging contrast and biopsies, are listed too.